**What passes and what fails in an ip-clause-review memo**

Anthropic's claude-for-legal repository includes an ip-legal plugin whose ip-clause-review skill has Claude write a memo on an agreement's IP clauses. The table contrasts output that meets four of the skill's rules with output that breaks them. "Practice profile" means the plugin's CLAUDE.md configuration file.

| Topic | Meets the rule | Breaks the rule |
|---|---|---|
| Ambiguous IP allocation | The clause is flagged for an attorney. | The question is decided silently. |
| Citations | Each has a source tag, and `verify` tags are intact. | Tags are missing, or a `verify` tag was stripped. |
| Approval | The approver is named per the practice profile. | The memo says only "escalate to legal." |
| Marking | The work-product header is on the output. | The header is absent. |

The first row rests on an analogy that the skill states directly. Raising a flag on an ambiguous clause that turns out to be fine is a "two-way door." Letting an unresolved allocation get signed is a "one-way door," with the error coming to light in diligence, financing, or litigation.

The other three rows come from the quality checklist that Claude works through before delivery. Source tags record where a citation came from, as in `[Westlaw]` or `[user provided]`. Those containing `verify`, such as `[model knowledge — verify]`, mark citations that the skill says carry higher fabrication risk and should be checked first. For approval, the memo template has a dedicated line:

```markdown
**Approval needed from:** [name, per practice profile]
```